**Q: Don't I have to ask Claude for JSON and run `json.loads` on the text myself to get an entity profile as an object?**

No. The Claude Cookbook knowledge graph guide uses structured outputs in the Anthropic Python SDK: you pass a Pydantic class to `client.messages.parse` as `output_format` and read the typed object from `response.parsed_output`. The model is `claude-sonnet-5-5`, kept in a constant named `SYNTHESIS_MODEL`. This version shortens the guide's prompt:

```python
import anthropic
from pydantic import BaseModel

client = anthropic.Anthropic()
SYNTHESIS_MODEL = "claude-sonnet-5-5"

class TimeRange(BaseModel):
    start: str
    end: str

class EntityProfile(BaseModel):
    summary: str
    key_facts: list[str]
    time_range: TimeRange

SUMMARIZE_PROMPT = """Generate a knowledge-graph profile for this entity.
Entity: {name} ({etype})
Source excerpts mentioning this entity:
{excerpts}
Known relations in the graph:
{relations}"""

def get_profile(name, etype, excerpts, relations) -> EntityProfile:
    response = client.messages.parse(
        model=SYNTHESIS_MODEL,
        max_tokens=4096,
        messages=[{"role": "user", "content": SUMMARIZE_PROMPT.format(
            name=name, etype=etype, excerpts=excerpts, relations=relations)}],
        output_format=EntityProfile,
    )
    return response.parsed_output
```

The returned value is an `EntityProfile`, so `profile.summary` and `profile.time_range.start` work directly.